# Bash hooks on Windows when Git is absent

A hook runs at a set point in a session, and some hooks, such as `PreToolUse` and `PermissionRequest`, match tool calls. On a Windows device running Claude Desktop on 3P, how such a hook behaves depends on whether Git for Windows is installed.

When it isn't, and the hook sets neither `shell` nor `args`, Claude Code runs the hook in PowerShell. Tasks are no exception. Their hooks run the same way, on the device itself rather than in the virtual machine.

This creates a problem for a `PreToolUse` or `PermissionRequest` hook written for Bash. The hook can block every tool call that it matches, with an error such as:

```text
blocking because Git Bash wasn't found
```

Two small edits look like remedies and are not. Adding only `"shell": "powershell"`, or only `"onFailure": "continue"`, doesn't fix the hook. The tool calls can remain blocked, or they proceed without the hook's check.

An administrator who wants to keep the hook in Bash changes the device instead:

1. Install Git for Windows on each device in its default location, `C:\Program Files\Git`.
2. If the hook has `"shell": "powershell"`, remove it.
3. Quit Claude Desktop and open it again.

Failure handling is a separate matter. A hook that fails or times out lets the tool call go ahead. Adding `"onFailure": "block"` to the hook makes the tool call stop in those cases. These changes apply whether the hook comes from a plugin or from Claude Code managed settings.